**EasyGerber in the Claude marketplace: a briefing**

EasyGerber is a plugin for circuit board work, listed in the Claude marketplace at claude.com/marketplace/plugins/easygerber, and it can be added to Claude. Its listing gives its purpose as "AI PCB design, layout, and routing." PCB is short for printed circuit board, layout is the placement of parts on the board, and routing is the drawing of the electrical connections between them.

Two components come with the plugin, and their names differ only in capitalization. The first, Easygerber, is a connector, a link to an outside service, and it connects to www.easygerber.com. The second, easygerber, written in lowercase, is the component for working with EasyGerber circuit boards.

According to its description in the listing, the lowercase easygerber component lets Claude perform five operations on EasyGerber boards: create, inspect, revise, export, or explicitly delete. It also covers submitting feedback about EasyGerber, with the condition that the feedback is user-requested. All of these actions use EasyGerber's remote MCP tools. MCP stands for Model Context Protocol, through which a service exposes tools to a model such as Claude, and "remote" means that the tools are reached over a network.

The uses named for the easygerber component include EasyGerber board work and bug reports. These match the two halves of its description: the five board operations on one side, and the submission of user-requested feedback on the other.